`hasNextPage()` and `getNextPage()` are the Anthropic TypeScript SDK's convenience methods for manual pagination of Claude API list results. Awaiting a list method returns a single page, and that page's items are in `page.data`. The two methods then move you forward one page at a time.

```typescript
let page = await client.messages.batches.list({ limit: 20 });
for (const messageBatch of page.data) {
  console.log(messageBatch);
}

while (page.hasNextPage()) {
  page = await page.getNextPage();
  // ...
}
```